**`allowed_hosts` and `allow_mcp_servers` under limited networking**

`allowed_hosts` and `allow_mcp_servers` are separate controls in a Claude Managed Agents environment with `networking.type: limited`. The first gates what shell commands in the sandbox can reach. Setting `allow_mcp_servers: true` is the opt-in for the platform's own connection to the MCP servers an agent declares, and a session without it fails with `mcp_egress_blocked_error`. Anthropic's Sentry triage quickstart keeps `allowed_hosts: []`, so `bash` has no network and Sentry is reachable only through the MCP tools.